# Troubleshooting: Claude Code ignores my `permissions.defaultMode`

**Symptom.** You set `permissions.defaultMode`, the Claude Code key that picks the permission mode for new sessions, and a session opens in a different mode.

**Check the value.** The accepted strings are `"default"`, `"acceptEdits"`, `"plan"`, `"auto"`, `"dontAsk"`, `"bypassPermissions"`, and `"manual"`. When the key is absent, Claude Code uses the built-in default for your surface.

**Check the file.** Any settings file may hold the key, but two values are restricted. Neither `auto` nor `bypassPermissions` takes effect from project settings (`.claude/settings.json`) or local settings (`.claude/settings.local.json`). Move them to your user file, `~/.claude/settings.json`:

```json
{
  "permissions": {
    "defaultMode": "auto"
  }
}
```

If a repository's `bypassPermissions` worked earlier and stopped after an upgrade, the version explains it. Before v2.1.257, Claude Code accepted that value from any file.

**Check the surface.** When the VS Code extension starts the conversation, Claude Code reads the key from user settings, managed settings, and `--settings` values only, so a project or local value is skipped whatever it says. A cloud session honors just four values from this key: `acceptEdits`, `plan`, `default`, and `auto`. That leaves out `dontAsk` and `bypassPermissions`.

**Check the launch command.** The `--permission-mode` flag wins over the setting for that one session. So does `--dangerously-skip-permissions`, its equivalent for `bypassPermissions`, except that Claude Code ignores that flag while `permissions.disableBypassPermissionsMode` is set. A script that starts Claude Code like this opens in plan mode even when your settings say `acceptEdits`:

```bash
claude --permission-mode plan
```